# Decision guide: where a subpoena goes after `/subpoena-triage` reads it

The `/subpoena-triage` skill belongs to the litigation-legal plugin in Anthropic's claude-for-legal repository. It labels each served subpoena as one of five types: third-party document (civil), third-party deposition, party, regulatory civil investigative demand (CID), or grand jury. Different rules govern each, and the skill requires the details to be confirmed against the forum's rule, researched earlier in its Step 0. The label and the case caption then decide the routing.

**Is it a grand jury subpoena?** If so, the triage stops. The matter is criminal and lies outside the skill's scope, so Claude's instruction is to flag it for escalation to criminal counsel immediately.

**Is the company a party to the case?** A party subpoena is handled as discovery and not as an inbound item. Claude is told to compare the caption with the matters recorded in the plugin's log:

```
~/.claude/plugins/config/claude-for-legal/litigation-legal/matters/_log.yaml
```

When the caption matches a logged matter, the subpoena is routed to that matter's workflow, and the triage serves only as information.

**Is it a third-party subpoena with a caption nobody recognizes?** In that case the skill directs Claude to capture the parties and log the subpoena as a standalone inbound item.

**Have several subpoenas arrived from the same case?** These are flagged as coordinated issuance. The reason is practical: a single response strategy may apply to all of them.

The last three questions make up the step that the skill calls the portfolio cross-check, in which a new subpoena is compared with the portfolio of matters that counsel is already tracking.